# Worked Example: Following a Court Order Through Adalat AI's WhatsApp Helpline

Suppose a Kannada-speaking litigant in India wants to know where a case stands. Anthropic's case study on the legal-tech nonprofit Adalat AI says that most court portals would serve this person poorly: navigation is non-intuitive, there are multiple CAPTCHAs, and nearly all content is in English. Low-income and non-English-speaking families are often left unaware of events in their own cases.

Adalat AI's alternative is a WhatsApp chatbot built on the Claude API, which the case study calls India's first AI-powered national case information helpline. More than 500 million people in India already use WhatsApp daily.

**Finding the case.** Anyone in the country can search for their court case through the chatbot.

**Checking the record.** The litigant can see the case status, review its history and look up the next hearing date.

**Getting the order.** The helpline lets the user download orders, which are often lengthy and full of formal English legal jargon.

**Understanding it.** Claude's role is to summarize and translate, and Adalat AI selected Claude Sonnet 4.5 and Haiku 4.5 after comparing models. The document is condensed into clear, actionable takeaways in the user's chosen language, which at the time of the case study could be English, Hindi, Kannada or Malayalam.

CEO Utkarsh Saxena illustrated the result with a 15-page English order turned into three clear paragraphs in Kannada or Hindi. They explain what was decided, what the litigant needs to do and when the next hearing is. "For the first time, a litigant can understand their own case without depending entirely on their lawyer or a paid intermediary," he said.